**Change request: adopt the setup-added CA on our Kubernetes MCP tunnel (Claude Enterprise, Helm)**

*Scope.* Our Helm install of the Claude Enterprise MCP tunnel lost its stored certificate authority (CA), and setup added a new one. The switch is performed in the cluster. The install uses the name `mcp-tunnel`; an install with another name substitutes that name in every command.

*Prerequisites.* The operator needs OpenSSL 3. If this is a research preview tunnel, it must be on release 3.0.0 or later. The working directory must hold no `ca.crt` worth keeping, since the first command below overwrites that file.

*Execution.*

```bash
kubectl -n mcp-tunnel get secret mcp-tunnel -o jsonpath='{.data.ca\.crt}' | base64 -d > ca.crt
kubectl -n mcp-tunnel get secret mcp-tunnel -o jsonpath='{.data.tls\.crt}' | base64 -d |
  openssl verify -no-CApath -no-CAstore -CAfile ca.crt &&
  kubectl -n mcp-tunnel rollout restart deployment/mcp-tunnel &&
  kubectl -n mcp-tunnel rollout status deployment/mcp-tunnel
```

The CA is read from the `mcp-tunnel` Secret, the stored server certificate is verified against it, and the `&&` chain restarts the deployment only after verification succeeds. Without `OK` in the output, the change stops and nothing is revoked.

*Validation.* The operator prints the install's CA fingerprint, and an Owner (Owner or Primary Owner) compares it with the CA that setup added. On a mismatch, nothing is revoked and the CA that setup created is replaced. On a match, the operator waits until no old pod remains, and runs a tool call through the tunnel only after that.

*Cleanup.* Once the tool call test passes, the old CA is handled by the procedure for revoking an unused certificate. An Owner revokes each setup token obtained for this install under **Setup tokens**, skipping those already revoked. The operator deletes any `tunnel-setup` Secret.